**`type`, `access_token`, and `expires_at`**

`type`, `access_token`, and `expires_at` are the three fields of `credentials/customer.json`, the file that holds a Linked billing customer's token in an agent sandbox (Claude Platform OAuth, a Beta Service).

```json
{
  "type": "oauth_token",
  "access_token": "sk-ant-oat01-...",
  "expires_at": 1793635200
}
```

`type` is set to `"oauth_token"`, `access_token` contains the customer's OAuth access token, and `expires_at` gives the moment that token expires, in Unix seconds. Put the `credentials` folder next to the `configs` folder, inside one configuration directory.